`api.requestedAccessTokenVersion=2`, applied to the app registration that represents the Claude API audience, makes Microsoft Entra ID issue v2.0 tokens for that audience. Anthropic's Entra federation setup assumes this version. With the registration's client ID in `APP_ID`, the setting is part of this update:

```bash
az ad app update --id "$APP_ID" \
  --identifier-uris "api://$APP_ID" \
  --set api.requestedAccessTokenVersion=2
```

A reused registration may emit v1.0 tokens instead. When a decoded token shows `ver` as `1.0`, its claim names and values differ, so address that before you continue.